**Q: NIST and the NSA have both published Zero Trust guidance, with NIST first. Do I have that right?**

Yes. NIST published SP 800-207 Zero Trust Architecture in 2020, and the National Security Agency (NSA) followed in 2026 with its Zero Trust Implementation Guides, abbreviated ZIGs. Anthropic's guide on Zero Trust for AI agents presents the two as the concrete guidance that came out of the industry's move away from perimeter-based security. In the guide's view, these frameworks together codify a set of principles that redefine how organizations approach security.